"Don't let infrastructure slow down your agent build," published by Anthropic on December 14, 2026, recommends building a prototype on mock data and showing it as quickly as possible. The advice is given for teams still deciding whether a use case is worth it, but the article generally recommends it in all instances, saying that "Claude is very good at working backwards from prototypes." It adds that a live demo that looks real will persuade teams more than any architecture diagram.